# Batch output arrives as one file

A single file is what a developer gets back from a batch of Claude Messages requests. No stream of output is offered, so an application that displays a response while it is being streamed cannot get that behavior from batch processing. The restriction is enforced through validation: when a request in a batch carries `stream: true`, the Message Batches API answers with a validation error.